# Questions a reviewer might ask about a clinical-trial-protocol draft

These answers describe Step 4 (Protocol Operations and Statistics) of the clinical-trial-protocol skill in Anthropic's anthropics/healthcare repository.

**What is the content of Sections 8-11 based on?**
Structure and regulatory requirements come from the selected protocol template, adapted to the specific intervention and indication. Four sources supply the data: the sample size calculation results, the intervention metadata, the clinical research summary and the protocol draft written so far.

**Is the enrollment target always calculated?**
No. Should the sample size calculator script fail, Claude is instructed to borrow enrollment numbers from similar trials identified in the Step 1 research. A prominent disclaimer then states that the calculation could not be performed, lists those trials' NCT numbers and calls for biostatistician review and validation.

**What should the primary endpoint description contain?**
It should set out the measurement procedure and the instrument or scale, with name, range and clinically meaningful difference, plus a validation reference and domains if the scale is validated. It should also give timing per the Schedule of Activities and say who assesses: a trained investigator, blinded assessor, central reader or the participant by self-report. Training, quality control, calibration for devices, source documents and eCRF entry complete the description.

**Which validated instruments does the skill mention?**
Its list consists of examples, and the choice must suit the indication.

- Cognition: MMSE, MoCA
- Function: Karnofsky, ECOG, Barthel Index
- Quality of life: EQ-5D-5L, EORTC QLQ-C30, SF-36
- Symptoms: disease-specific scales
- Imaging criteria: Lugano for lymphoma, RECIST v1.1 for solid tumors